**Turning on Workload Identity for Claude apps gateway on GKE**

*Standard GKE cluster, existing node pool, deploying Claude apps gateway. Commands to enable Workload Identity?*

You need two commands. Workload Identity is what lets the gateway pods inherit a Google service account's credentials once that account is bound to their Kubernetes service account. First enable it on the cluster, with `$REGION` and `$PROJECT_ID` set to your deployment's region and project:

```bash
gcloud container clusters update <cluster> --region="$REGION" \
  --workload-pool="${PROJECT_ID}.svc.id.goog"
```

On a Standard cluster, existing node pools also need the `GKE_METADATA` setting:

```bash
gcloud container node-pools update <pool> --cluster=<cluster> \
  --region="$REGION" --workload-metadata=GKE_METADATA
```

Autopilot enables `GKE_METADATA` by default, so the node pool command matters only for Standard clusters like yours. These steps come from the Google Cloud example for Claude apps gateway, a working example to adapt rather than a supported production deployment.